Why might an agent fail to follow a "Contact support" link on a page it just read, while succeeding with a bare `example.com/docs`? On Claude Managed Agents (beta), fetching is limited to URLs already present in the session. A URL can qualify even with the `https://` part missing, but a link whose visible text is words rather than the address is not always openable. Both behaviors belong to the `web_fetch` tool and its rule about previously seen URLs.